**What does "Claude's eyes and ears" mean in the Anthropic CI scaling article, and what should I measure?**

The phrase describes service instrumentation. Sachin Malhotra, in his September 14, 2026 article on scaling test impact analysis at Anthropic, recommends instrumenting services so that they act as Claude's eyes and ears. He says this allows Claude to hill-climb and fix problems incrementally, much better and faster than engineers could manually. On what to watch, he singles out one check in particular: make sure the number of continuous integration (CI) jobs coming in equals the number going out.